Anthropic's cache duration test on Claude Fable 5.1 placed the break-even between the 5-minute and 1-hour prompt cache at 3.1% of turns paused. Break-even is the share of paused turns at which the two durations cost the same. The figure comes from one workload, a 20-issue triage job run in August 2026 at the model's launch prices. In that job the 5-minute cache was cheaper with no pauses, and the 1-hour cache was cheaper with 10% of turns paused.